Board or executive reporting, a cost basis summary by asset class, or a balance file for an external party calls for a cleaner layout than the TRES Finance Asset Balances report offers, without changing the underlying data. Asset Balances V2 provides that, under API type `RAW_BALANCES_V2` with tabs Asset Balances - PT, Cost Basis and raw_data. For past-date balances it is the wrong choice: Time Capsule is unavailable in V2, and the TRES Finance report catalog directs users to Archives or to Asset Balances with Time Capsule.